**My tool descriptions only say what the tool does. Is that enough when Claude calls the tool from code?**

Add the output format as well. In programmatic tool calling on the Claude API, Claude writes code that calls your tool in a code execution container and handles the result there. If the description states that the tool returns JSON, Claude attempts to deserialize the result and process it in code.

A description such as this one names the format:

```json
"description": "Execute a SQL query against the sales database. Returns a list of rows as JSON objects."
```

The more detail you give about the output schema, the better Claude can handle the response programmatically. For a query tool, that could mean listing the fields that each row contains.